**Keeping a base branch current in Code**

A local base branch that has fallen behind is updated by running this command:

```bash
git pull
```

Claude Desktop no longer does it in the background, so neither the branch nor the files in the checkout are moved forward that way. The background update had belonged to worktree sessions in Code, and it ended with v6.6395.0, released on 2026-11-17.